Black backgrounds in Word are the problem to guard against when shading table cells with the `docx` JavaScript library. The resume-generator demo in anthropics/claude-agent-sdk-demos includes a docx skill tutorial, `docx-js.md`, that marks the prevention as critical and applies it to its header cells, which are filled with `D5E8F0`. The prevention is to set the shading type, every time, to `ShadingType.CLEAR`:

```javascript
// ⚠️ CRITICAL: Always use ShadingType.CLEAR to prevent black backgrounds in Word.
shading: { fill: "D5E8F0", type: ShadingType.CLEAR },
```